**Questions and answers: why per-person token usage can mislead**

These answers concern `GET /v1/organizations/analytics/usage`, the Claude API's beta usage endpoint. Calls need a `read:analytics` API key or an Admin API key, and organizations with HIPAA readiness enabled receive a 400 error.

*Does `group_by[]=actor` always name a person?*
No. A user takes priority when one is attributed. Failing that, `group.actor` is the service account, next the federated (cloud-platform) identity, and last the API key.

*Why are there several rows with a null actor?*
Usage with no attributable identity reads null, and so does each distinct identity that the server can't render, in a row of its own. A reader who is a member able to see only some workspaces also gets null for users' and federated identities' usage.

*Why do Slack members' rows fall short of the Claude Tag total?*
Claude Tag (Claude in Slack) leaves `claude_tag_user_id` null when usage isn't attributed to one user, as with `monitoring` usage and `proactive` usage Claude initiated. The field holds Slack user IDs like `U0123ABCDEF` rather than claude.ai user IDs, is null outside Claude Tag, and can't be combined with `group_by[]=rbac_group_id` or `rbac_group_ids[]`.

*What do the `claude_tag_category` values mean?*
`dm` is direct messages with Claude, `engaged` is someone addressing Claude in a channel or thread, `monitoring` is Claude watching a channel on request, `proactive` is an unaddressed response, and `scheduled` is a scheduled routine. More may be added, and other products' usage reads null.

*Is Claude Meetings usage counted as a member's?*
Some is, such as Claude using a member's connectors in a meeting. The product value `claude_meetings` covers work run for the organization, though part of that appears under `claude_code`, including work from before reports showed `claude_meetings`.